The "Meeting SDK (iOS) Pointers" page is the file `references/ios.md` inside the meeting-sdk skill of the Zoom plugin, a partner-built Claude plugin kept in Anthropic's knowledge-work-plugins GitHub repository. It serves as a quick starting point for questions about the iOS version of the Zoom Meeting SDK, to be read before diving into the deeper iOS references. Its first instruction, under "Start here", is a link to the iOS skill file at `../ios/SKILL.md`.